**Q: Which endpoint ties a storage bucket to one specific customer, and what's the field called in PHP and C#?**

Call `POST /v1/organizations/external_storage` in the Admin API. To register a customer's own bucket for Enterprise Frontier Safeguards (EFS) on Claude Platform, set `user_profile_id` to that customer's user profile ID. The SDKs spell the field differently by language:

- PHP: `userProfileID`
- C# and Go: `UserProfileID`
- Java: `userProfileId`

Watch the capitalization, since PHP ends in `ID` and Java ends in `Id`. Include the field in this registration request. The user profile can't be added after registration, and without it other customers' data can end up in the bucket.